**Worked example: a change to a sensitive repository with Claude Code**

Priya is modifying login code in a repository her team treats as sensitive, using Claude Code on her own computer.

**Setup.** The repository has project-specific permission settings. She wants additional isolation, so she runs the whole Claude Code (local mode) process inside a dev container; the sandbox runtime is the other option for this. She audits her permission settings regularly and does so again now:

```text
/permissions
```

**During the work.** Priya uses the Security guidance plugin, which has Claude review its own code changes during the session and fix vulnerabilities in them. She still reads every suggested change before she approves it.

**Before opening a pull request.** She wants a check that covers the changes on her current branch, so she runs an on-demand security pass:

```text
/security-review
```

The two tools differ in timing and target. The plugin acts during the session on changes Claude made, and the command runs when she invokes it, over the current branch's changes.

**An unexpected finding.** Along the way she notices behavior in Claude Code itself that appears to be a security vulnerability. She does not disclose it publicly. She submits it through Anthropic's HackerOne program, writes out detailed steps that reproduce the problem, and allows Anthropic time to address the issue before any public disclosure.